**Changing a cloud session's permission mode**

You aren't locked into the permission mode you chose when starting a Claude Code cloud session. The mode can be picked at creation and picked again while the session runs. In both cases the control to use is the mode dropdown. The rule covers sessions outside Projects, where a project means Claude starting and tracking several cloud sessions for a single body of work.